Since lesson pages end up on a photocopier, a direction such as "the box on the right" is replaced by one that names its target, such as "the Evidence column". Color may be used as long as words carry the same meaning, and neither position nor decoration may carry it alone. Labels say what belongs in each write-in space, and a drawn response such as a number line comes with its task in words. These accessibility requirements appear in the output contract of `k12-lesson-plan-creation`, a Claude for Teachers skill.